Maya left an agency job to work as an independent brand designer. Within a month she was juggling a spreadsheet of clients, a document folder of agreements, a stopwatch app and a separate billing tool. She already used Claude and wondered whether anything in its marketplace was built for someone in her position.

Bonsai is listed as a plugin in the Claude marketplace at claude.com/marketplace/plugins/bonsai. Its listing sums up what it offers as CRM (customer relationship management, meaning records of clients and contacts), proposals, contracts, time tracking and invoices for freelancers and consultants. Those areas match the jobs Maya had spread across four tools. The listing page has an "Add to Claude" link, which opens in a new tab, for connecting Bonsai to Claude.